**What Claude Sonnet 5.6 shares with Claude Sonnet 5.5 on limits, and what it doesn't**

Rate limits on the Claude API are shared between Claude Sonnet 5.6 and Claude Sonnet 5.5, and any custom limits are part of what's shared. The ramp limit is the exception: Claude Sonnet 5.6 has one of its own. For that reason, heavy traffic should move to `claude-sonnet-5-6` gradually instead of all at once. This arrangement is described for the Claude API specifically and matters to applications migrating from Claude Sonnet 5.5.